`previous_message_id` accepts a given response `id` one time only on a Claude API message thread (beta). Once you have continued from a response, the next request has to point at the newer response that resulted. Threads are append-only, so an earlier turn can't be edited in place or used as a fork point. For an edit or a branch, send the conversation as you want it in a new create request (`"thread": {"type": "create"}`), which starts a separate thread.